**Who blocks cloud metadata endpoints when the Claude apps gateway doesn't resolve names**

Blocking `169.254.169.254`, `metadata.google.internal`, and other cloud metadata endpoints becomes the forward proxy's job once the Claude apps gateway stops resolving proxied hostnames. The same goes for link-local addresses, `0.0.0.0` (the unspecified address), and the loopback of the host that runs the proxy. A rule on names alone isn't enough: the proxy has to reject these by resolved address as well. This responsibility applies whenever proxy-only egress, the hostname-forwarding mode on v2.1.277 or later, is active.